**Worked Example: Identifying Deprecated Tunnel Certificate Calls to the Claude API**

Suppose a developer searches a codebase for calls to the Claude API's tunnel certificate endpoints and finds four request templates. In them, `{tunnel_id}` stands for a tunnel's identifier and `{certificate_id}` stands for a certificate's identifier.

```
A  POST /v1/organizations/tunnels/{tunnel_id}/certificates/{certificate_id}/archive
B  GET  /v1/organizations/tunnels/{tunnel_id}/certificates
C  GET  /v1/organizations/tunnels/{tunnel_id}/certificates/{certificate_id}
D  POST /v1/organizations/tunnels/{tunnel_id}/certificates
```

Two questions are enough to name each one: where the path ends, and which HTTP method it uses.

Request A is the only one that ends in `/archive`. Sent with POST, it is Archive Tunnel Certificate, a deprecated endpoint.

For request B, the path stops at `certificates` and the method is GET. That combination is List Tunnel Certificates, which is deprecated too.

Request C also uses GET, but its path continues to `{certificate_id}` and stops there. This is Get Tunnel Certificate, likewise marked deprecated.

The last one, request D, has exactly the path of request B. Its method is POST, which makes it Create Tunnel Certificate, and it is deprecated like the others.

The developer's tally is two POST calls (create and archive) and two GET calls (list and get). Every one of the four requests targets an endpoint that the Claude API reference marks as deprecated.